**Where do failures show up on a Managed Agents stream? I only planned for a try/except around the loop.**

A Claude Managed Agents session (beta) reports its errors as an event named `session.error`, so your loop needs to look for it among the other event types. In Python, with `stream` opened through `client.beta.sessions.events.stream(session.id)`, add a branch for it:

```python
for event in stream:
    match event.type:
        case "session.status_idle":
            break
        case "session.error":
            error_message = event.error.message if event.error else "unknown"
            print(f"\n[Error: {error_message}]")
            break
```

The conditional reads `event.error.message` only when `event.error` is set and falls back to `"unknown"` otherwise. After printing the message, the branch breaks out of the loop so that the program stops reading events.